**Specification for a pre-merge check on self-hosted Claude Managed Agents settings**

This check reads a proposed YAML settings file, along with the environment variables planned for the server, and reports problems before a restart exposes them.

| Rule | Finding | Reason |
| --- | --- | --- |
| R1 | A key that the team's installed server doesn't know | The server refuses to start, and its error locates the key. |
| R2 | An "Environment only" setting in the file | Startup fails. |
| R3 | A variable made up for a "File only" setting | That setting has no variable. |
| R4 | A setting labeled, for example, "`bedrock` only" while another provider, store, or secret manager is in use | The server doesn't start. |
| R5 | Unquoted text that resembles a number or boolean | The server might not start, or Helm might change the value silently. `"0123"` is the safe form. |
| R6 | A duration without a unit, or an integer with a sign, leading zero, or underscore | Durations look like `30s`, `5m`, or `1h`, and integers are plain digits. |
| R7 | A list in the wrong shape | Files take YAML lists, and variables take comma-separated strings. |
| R8 | The same setting in both places (warning) | The variable overrides the file, which overrides the default. |

For R8, the check flattens nested YAML into dotted keys, one dot per level. It then builds each variable name from `CMA_` and the capitalized key with two underscores per dot, so `health.check_interval` maps to `CMA_HEALTH__CHECK_INTERVAL`.

The R1 message should point authors to `cma-server.example.yaml` at the top of the archive, which annotates the common keys. It should add that a rejected setting shown in Anthropic's self-hosted documentation calls for a server upgrade.

On Kubernetes, the check's input is the server Helm chart's `server.config` value, taken from the values file.